An engineering manager at a robotics startup is drafting a note that says, "Every shell command in Claude Code is now confined by company policy." Before sending it, she asks the administrator whether that sentence is accurate.

It overstates things. The company requires Bash sandboxing through managed settings, which limits where Claude's shell commands write and which hosts they reach. Apart from tools and programs that have their own controls, three kinds of shell commands and sessions can run outside those limits:

* Commands matching an `excludedCommands` entry, whether an administrator or a developer added it
* Commands a developer types after `!`, which run unsandboxed in most sessions
* Sessions in an Anthropic-hosted environment, where Claude Code can start with sandboxing dependencies missing and then runs commands unsandboxed

Her note should list these three exceptions so that teams know where the policy stops.